**Q: Owner of a Team plan. Where do I disable web search and the Chrome extension for Cowork users?**

They are two separate controls, and both are available to owners of Team or Enterprise plans.

- **Web search:** Go to Organization settings > Capabilities and turn it off there. The setting covers both Claude Cowork and Chat.
- **Claude in Chrome:** Go to Organization settings > Claude in Chrome to turn it off.

These switches matter if you rely on network egress permissions. Cowork respects those permissions in general, but they don't apply to web search, web fetch or MCPs, including Claude in Chrome, so restricting egress does not shut off web search or Claude in Chrome.